**Why might some spend stay outside my cost codes even when no claude.ai project is missing a tag?**

Project tags have a limited reach, for two reasons. First, some Claude Enterprise usage isn't part of any project, and a project's tags count only for usage inside that project. Second, they count only in some Claude products; the Claude Help Center article "Track spend by cost code with project tags" covers which. A project tag is a label such as `cost_code` set to `CC-2075`, which your systems can apply through the Admin API beta. When you design a chargeback on top of it, plan for a share of spend that project tags don't classify.